Quiz questions for a mining-safety course come from `claude-fable-5-2`, with another model covering refusals. The course's developer sees a first attempt with zero output tokens and wants to know why it was refused and whether it cost money. He searches that attempt's token entry for a reason and comes up empty.

He is looking in the wrong spot. With server-side fallback (beta on the Claude API and Claude Models on Google Cloud (Anthropic managed), header `server-side-fallback-2026-07-01`), the API retries a refused request on another model. The category of a declined attempt is in `trigger.category`, on the `fallback` block that follows the attempt.

That value settles the cost question. An attempt that declined before writing any output is billed only in the billed categories, so he reads `trigger.category` and checks whether it is one of them. An attempt that declined partway through its output is billed, with no such condition.